**Prefix check failures: three common causes**

Prefix check failures occur in the Claude API when something ahead of a thinking block differs from before. Three history changes trigger them in Claude Fable 5.1 conversations:

- injecting a per-turn reminder and removing it later
- summarizing older turns in place
- changing the system prompt mid-session

Each of these also invalidates the prompt cache. The invalidation runs from the changed point onward, so an edit near the start of the conversation affects more of the cache than an edit near the end.